`/new-sdk-app`, the Agent SDK Development Plugin command in anthropics/claude-plugins-official for creating a Claude Agent SDK application, tells Claude to make the setup experience interactive and educational. It includes the rule "ASK QUESTIONS ONE AT A TIME", meaning Claude should not put multiple questions in a single response. Claude is to begin with the first requirement question only and wait for the user's answer before moving to the next one.